**My itinerary is already built in Tineo. Is the Claude connection any use after the planning's done, like for weather or what to pack?**

Yes, both of those are covered. When Tineo, the travel-planning service, is connected to Claude through its marketplace plugin, Claude can check flight status, check the weather for a trip, generate packing lists and review expenses. In practice you could ask Claude for a packing list a few days before leaving, ask about your flight's status on the morning of departure, and go over the trip's expenses afterward. The plugin's tool list includes `generate_packing_list` and `flight_status_for_segment`. You need a Tineo account to use the connection.